**A file tool that has no reason to go online**

Ingrid, a data scientist, uses a containerized Model Context Protocol (MCP) server that parses spreadsheets in her project folder. Everything it does happens on her own disk, and she wants to be sure it cannot send those files anywhere.

Local MCP servers that operate purely on local files or tools need no network at all. With containers, denying access takes one flag when the container is launched:

```
--network=none
```

Her client can still talk to the server, because the stdio transport carries messages over the container's stdin and stdout.

The default when unsure follows the same line. Run local MCP servers with no network access unless they demonstrably need it, and know which destinations the remaining servers are expected to reach.